# Test plan for a Python history manager that uses on-demand compaction

The component under test tracks a Claude API conversation and calls `client.beta.messages.create(..., betas=["compact-2026-09-04"], messages=history, compaction={"type": "summarize"})`. This beta feature returns a `compaction` block, a signed summary that stands in for the messages sent.

**Trigger.** Feed responses whose `usage.input_tokens + usage.output_tokens` passes the configured limit. Expect a compaction call, with the conversation's model and system prompt, only when another turn is coming.

**Pending tool call.** End the last `assistant` turn with a tool call. Expect the tool results to be sent ahead of any compaction request, since the API rejects a request that lacks them.

**Successful swap.** Return `stop_reason == "compaction"`. Expect a replaced history, with nothing appended:

```python
assert history == [{"role": "assistant", "content": summary.content}]
```

**No summary.** Return any other stop reason. Expect the history to survive intact and a new attempt after the following turn.

**Block present.** Assert that each later request includes the block. Its absence can raise no error, yet Claude receives no summary. On models with preserved thinking, the thinking since the swap is invalidated too, along with earlier thinking unless the full history is resent.

**No leftovers.** Assert that no summarized message follows the block. The API can accept such messages silently and sends them to Claude again. On models with preserved thinking, thinking within and after those messages is invalidated.

**Serialization.** The preferred route is `client.beta.messages`. For any path that calls `client.messages` and converts blocks by hand, assert that it uses `to_dict()` or `model_dump(exclude_none=True)`. A bare `model_dump()` puts `citations: null` and `text: null` on the block, which the API rejects.